If a service expects two HTTP headers from Claude and a rotation request carries only one, the shorter list becomes the stored list. Rotating a `bearer` credential in a Claude Tag Bundle, which keeps secrets for services that Claude reaches from Slack, therefore means sending all the required headers again. Fields absent from the request, such as the name, stay untouched. Both results follow from the rule for the credential `update` operation in the Claude Tag API, a beta for Claude Enterprise organizations only: omitted fields are preserved, and sent lists overwrite.